**Shrinking history with async tools: check for a summary**

A long agent session with background tool calls can still be compacted, as long as compaction is triggered by a token threshold. Inspect the resulting `compaction` block before relying on it. A `content` value of `null` tells you that there's no summary: the API disregards such a block, the conversation remains uncompacted, and your application must hold on to the original messages. The Claude Messages API feature that does this is the `compact_20260112` edit, which is separate from the `compaction` parameter that async tools don't support.